A junior analyst at a boutique advisory firm has been handed the firm's own PowerPoint template and wants general guidance on how slides in a pitch deck should look, without overriding the house style. Anthropic's GitHub repository anthropics/financial-services has a file for this. Inside the Pitch Agent plugin, the pitch-deck skill includes a reference called `formatting-standards.md`, found at `plugins/agent-plugins/pitch-agent/skills/pitch-deck/reference/formatting-standards.md`. It holds general PowerPoint formatting guidance for pitch deck creation, with topics such as layout, text, tables, charts and fonts. The file calls its contents "best practices that should be adapted to the specific template being used." The analyst therefore treats its recommendations as starting points and adjusts them to the firm's template.